Contacting your account manager is how you get access to faster output on one particular Claude model: Claude Opus 5. The feature in question is still a research preview for that model, and it appears only on the Claude API, where the Messages API and Managed Agents both carry that preview status. It is not listed for Claude Opus 5 on Microsoft Foundry or on either Google Cloud platform. The feature is fast mode, enabled with `speed: "fast"`, plus the `fast-mode-2026-02-01` beta header when you use the Messages API.